**The deletion that left no event**

A logistics company keeps a local table of its Claude projects and removes a row only when it sees a deletion event. Over time the table accumulates rows whose lookups fail with 404 `not_found_error`, and the developer suspects that the event reader is dropping records.

The reader may be working correctly. In the Compliance API, the Activity Feed records no `claude_project_deleted` activity when an organization's retention policy deletes a project. A table that depends only on that activity never learns about those removals.

The developer should still reconcile failing IDs against `claude_project_created` and `claude_project_deleted` activities, but should not read a missing deletion activity as proof that the project survives. The 404 is not conclusive either, because the Compliance API doesn't return every project in the new projects experience.